`<instructions>`, `<context>` and `<input>` are examples of XML tags that divide a Claude prompt by content type. Giving each type its own tag reduces misinterpretation and helps current Claude models, including Claude 4.6 and later models and Claude Haiku 4.5, parse complex prompts unambiguously. The benefit is especially clear when instructions, context, examples and variable inputs appear together.

```xml
<instructions>Summarize the message in one sentence.</instructions>
<context>The summary appears in a team inbox.</context>
<input>{{MESSAGE}}</input>
```